**Tracking the model's replies in Cowork telemetry**

To learn which model answered in a Cowork session, how long the reply was and which API request produced it, read `model`, `response_length` and `request_id` on the event that Cowork emits once a response containing text is complete. That event also includes the standard attributes, `event.timestamp`, `event.sequence` and `response`, and it adds `tool_use_id` for text delivered through a message tool. Its name is `assistant_response`. Team and Enterprise organizations receive it through OpenTelemetry monitoring with Claude desktop app 1.17377 or newer.